With the future workflow for order amendments agreed, an engineer at a manufacturer faces a blank whiteboard. She needs to know what the technical design should specify and where to look for proven structures.

Step 03 of Anthropic's forward deployed engineering (FDE) playbook, "Design the agent architecture," covers this. The design starts from the current-state process captured in discovery, which the team first reimagines with an agent in it. The architecture is then designed for that reimagined workflow, and it specifies the triggers, the tools, the decision points, the escalation paths, and how the work splits into sub-agents and tools.

For structures, the December 7, 2026 article "How Anthropic's engineers turn ideas into AI agents" points to Anthropic's "Building effective agents," which lists the composable patterns the FDE team reaches for first.